**When should Claude do the lookup through a tool?**

*Our support content changes all day, and I don't know ahead of time what users will ask. I'm building on the Claude API and wondering how to get citable passages in. Also, should I just return every match to be safe?*

Tool-based search fits this. You define a custom tool, Claude calls it, and your application answers with `search_result` blocks, each holding a source, a title and text, inside the tool result. This method is intended for real-time searches and dynamic RAG (Retrieval-Augmented Generation) applications. Returning every match is a bad idea: limit the output to the most relevant results so the context doesn't overflow. The tool should also send back an appropriate message when a search fails.